**What OpenTelemetry SDK tracing on Claude Platform needs from your project**

*We have services in two languages that call Claude. Can I copy one OpenTelemetry SDK tracing setup into both?*

Plan on doing the setup once for each language. OpenTelemetry SDK tracing for Claude Platform is set up per language: you run the install command for that language, and you set up a tracer provider, the OpenTelemetry object that supplies tracers to your code. After that, configuration happens in two places, SDK options and environment variables. The install commands, the tracer provider setup, the options and the variables are documented at `https://platform.claude.com/docs/en/manage-claude/opentelemetry/sdk.md`. Look up each of your two languages there and take the command and option names from the page.